**Two things about command injection in Claude Code skills: where does stderr go, and does huge output get cut off?**

With the default `bash` shell, Claude Code merges stderr into stdout for a skill's injected commands, the `` !`<command>` `` placeholders that run before Claude sees the skill. Anything a command writes to stderr, such as warnings, appears in the injected text together with its normal output.

Large output isn't truncated. Once it passes the Bash tool's inline ceiling, it arrives as a file path plus a short preview. A very large `` !`gh pr diff` `` would therefore give Claude the path of a file and a preview. The PowerShell tool applies the same output-ceiling behavior to the commands it runs.